A research assistant got a good result from a many-agent comparison of survey reports, and her supervisor asks exactly which steps ran. She has been reconstructing the plan from scattered log lines.

The plan already exists as a file. In a Claude Code dynamic workflow, Claude writes a JavaScript orchestration script, and the runtime saves it under the session's directory in `~/.claude/projects/`. The result of the Workflow tool includes the path, so her Python Agent SDK code can capture it during the run and read the script afterward:

```python
# text is the Workflow tool result as a string
if match := re.search(r"Script file: (.+?\.js)", text):
    script_path = match.group(1)

# after the run
print(Path(script_path).read_text())
```

Scraping the path with a regex is a demo convenience and not a stable API. Dynamic workflows require Claude Code v2.1.154 or later; `claude-agent-sdk` 0.2.90 and later bundle a compatible CLI.